**Getting several separate answers about a PDF from one request**

Three different jobs on the same PDF can go into one Claude API call. The prompt lists them as numbered items, and each item ends by saying where its answer belongs, as in `(In <homer_results> tags.)`. In the example output of Anthropic's Claude Cookbook PDF notebook, where the model is set to `claude-sonnet-5-5`, the summary came back inside `<kindergarten_abstract>`, the recipe inside `<moosewood_methods>`, and the poem inside `<homer_results>`. The technique is a numbered prompt with XML-style tags, one tag per task.